Waiting for `session.status_idle` before answering a custom tool call can stall a client of Claude Managed Agents on Amazon Bedrock (beta): a session with other work to do remains `running`, so the idle event may be long delayed or never come. No wait is needed when the call already shows a decision. `deny` means the tool must not run, `ask` calls for a `user.tool_confirmation`, and `allow` means running it and returning `user.custom_tool_result`. That decision is the `evaluated_permission` field of `BetaManagedAgentsAgentCustomToolUseEvent`.